# How to set up Claude Code for long working sessions

These steps use your user settings file, `~/.claude/settings.json`, which accepts every key below.

1. **Decide how context is compacted.** `autoCompactEnabled` turns automatic compaction off or on. To control the timing, use `autoCompactWindow`, which sets how full the context gets before Claude Code compacts.
2. **Choose how auto memory behaves.** Switch it off or on with `autoMemoryEnabled`. If you want it stored in a directory of your choosing, name that location with `autoMemoryDirectory`.
3. **Handle time away from the keyboard.** With `askUserQuestionTimeout`, an unanswered question auto-continues after idle time. With `autoContinueAtUsageLimit`, Claude Code waits in the open session and continues the task automatically once a claude.ai usage limit resets.
4. **Get notified on your phone.** `agentPushNotifEnabled` lets Claude send a push notification to your phone. Claude sends one when it decides to.
5. **Keep up with output.** In fullscreen rendering, `autoScrollEnabled` follows new output to the bottom.
6. **Pick a release channel.** `autoUpdatesChannel` lets Claude Code follow the stable channel instead of latest.

**Moving these keys elsewhere.** The keys in steps 1, 2, 4, 5 and 6 go in any settings file, so they also fit a project's `.claude/settings.json`, its `.claude/settings.local.json`, or the managed settings an organization deploys. The two keys in step 3 are narrower: they belong only in user or managed settings, so leave them out of project and local files.